**Q: Our component docs come out structured differently depending on who writes them. Am I right that a Claude Code plugin can ship a template and have a command follow it?**

That's right. The plugin-features reference of the plugin-dev command-development skill, published in anthropics/claude-plugins-official, calls this template-based generation and recommends it for standardized output generation. The command pulls in a template bundled with the plugin through an `@` file reference under `${CLAUDE_PLUGIN_ROOT}`, which resolves to the plugin directory's absolute path. It declares `argument-hint: [component-name]` and asks for documentation about `$1`, the first argument, that follows the template structure:

```markdown
---
description: Generate documentation from template
argument-hint: [component-name]
---

Template: @${CLAUDE_PLUGIN_ROOT}/templates/component-docs.md

Generate documentation for $1 component following the template structure.
Include:
- Component purpose and usage
- API reference
- Examples
- Testing guidelines
```